Writing to a court or to opposing counsel means addressing a different audience than a clinic's own client. In the legal-clinic plugin of Anthropic's claude-for-legal repository, that work goes to a different skill, either `/draft` or `/status court`. A student preparing such a document should therefore not use the client-letter skill, which lists anything addressed to those recipients among the tasks it leaves out.